A recruiter and an operations analyst share a complaint over lunch. One is buried in job applications, the other matches records by hand, and both assume that coding tools are meant for developers only.

Anthropic's case study of Deepgram, a voice AI startup, reports otherwise for that company. Non-engineers at Deepgram stood up tools too, ranging from ops reconciliations to MVP (minimum viable product) apps in days. Deepgram's recruiting team used Claude Code, the coding agent at the center of the company's engineering loop, to handle its applicant surge.

These staff were not working on a separate setup. Deepgram had migrated the entire company to Claude Enterprise, and its workflows ran on the same skills and MCP infrastructure. Skills are reusable solutions kept as SKILL.md files, and MCP (the Model Context Protocol) connected Claude Code to systems such as Slack and Asana.